TTL ordering is the constraint that Claude prompt caching places on a request using two cache lifetimes at once. Both 1-hour and 5-minute cache controls are allowed in the same Claude API request, provided that entries with the longer TTL (time to live) come first. Any 1-hour entry has to sit ahead of every 5-minute entry, as in this `system` value for the Anthropic Python SDK:

```python
system=[
    {"type": "text", "text": "Product manual...",
     "cache_control": {"type": "ephemeral", "ttl": "1h"}},
    {"type": "text", "text": "Notes for this session...",
     "cache_control": {"type": "ephemeral"}},
]
```